A reporter covering banking technology is writing about AI coding tools and needs an example of a large financial firm that widened access after an initial rollout. JPMorganChase fits. An article dated Nov 9, 2026 on Anthropic's Claude enterprise announcements page reported that JPMorganChase expanded Claude Code, one of Anthropic's Claude products, to more employees across the firm. Its headline reads "JPMorganChase expands Claude Code to more employees across the firm". The wording matters for her story, since the headline says "more employees across the firm", which describes an expansion and is different from saying every employee. She can attribute the report to Anthropic, date it Nov 9, 2026, and name Claude Code as the product that JPMorganChase extended.